**Q: I'm looking at the Video SDK Windows folder in the Zoom plugin from anthropics/knowledge-work-plugins. I assumed `RUNBOOK.md` is mandatory and is the file the skill starts from. Is that right?**

No, on both counts. In the Zoom plugin's Video SDK Windows skill, the entrypoint is `SKILL.md`. The file `RUNBOOK.md`, which holds the Video SDK Windows 5-Minute Preflight Runbook, describes itself as "an operational convention (recommended), not a required skill file." So the runbook is something the plugin recommends, a checklist to go through before deep debugging of a Zoom Video SDK integration on Windows, while `SKILL.md` is where the skill itself begins.